**What is `CLAUDE_CODE_OAUTH_TOKEN` for, and why does my `/login` not stick in new Claude Code sessions while it's set?**

That environment variable holds a long-lived OAuth token, meant for CI pipelines and scripts that can't do a browser login. You generate the token with:

```bash
claude setup-token
```

Running `/login` with the variable set moves only the current session to the new login. The token ranks above subscription credentials from `/login` in Claude Code's precedence order, so to keep the new login in later sessions you have to remove the variable. Delete it from your shell profile and from any settings file that can set it, your user settings being one example.